Filling in `allowed_step_up_scopes` widens what an agent's token can come to hold on a self-hosted Claude Managed Agents server. The field belongs to an `agent_identity.wag.authorization_servers` entry for workload authorization grants and has no default. It lists values beyond the credential's scope that an MCP server can request with an `insufficient_scope` error. If the authorization server allows it, any MCP server under that entry can then add the listed values to any agent's token, and no person approves the change.